**Letting an unattended Claude Code worker accept messages despite project settings**

*Our repo's `.claude/settings.json` has `crossSessionInbound` set to `refuse`. I assumed that locks out my `claude -p` worker completely. Am I stuck?*

You aren't. `crossSessionInbound` decides what a Claude Code session does with messages from your other sessions, and the worker's own `--settings` value can override the project file. Give the worker this setting through `--settings`:

```json
{
  "crossSessionInbound": "accept"
}
```

The `-p` worker then takes messages with nobody approving them, even though the project's `.claude/settings.json` says `hold` or `refuse`.

Two sources still win over it. A `hold` or `refuse` in managed settings continues to apply, and so does one in `.claude/settings.local.json`. If messages still don't arrive, check those two places.